**Sizing a request before sending it**

Priya builds a contract-review tool. Each request carries a long PDF, a few scanned images and several tool definitions, and she estimates its size by dividing the character count by four. That guess says nothing useful about the images or the tools.

The Claude API's Token Count API fits her need. A call to `POST /v1/messages/count_tokens` counts the number of tokens in a Message, including tools, images and documents, without creating the Message. Claude generates no reply, so she learns the size first and decides afterward whether to send the request.

```
POST /v1/messages/count_tokens
```

She passes `model` and `messages`, plus `tools` when her request defines any. In the beta version of the endpoint, the result comes back as a `BetaMessageTokensCount` object.